Last year Helen's IT team set an idle timeout for streaming through an environment variable in Claude Code's managed settings. Now she changes that value and finds that sessions launched from the desktop app still behave as before. A colleague had added a timeout to the app's gateway configuration in the meantime.

The two settings overlap, and one wins. In Claude Desktop on third-party (3P), while `inferenceStreamIdleTimeoutSec` is set, it takes priority over `CLAUDE_STREAM_IDLE_TIMEOUT_MS` in Claude Code's managed settings for sessions that the app starts. Helen should therefore adjust `inferenceStreamIdleTimeoutSec`, which is the extra wait for model output on a streaming response sending only keep-alive pings. It is measured in seconds, accepts 300 to 1,800, applies to the gateway provider only, and has been available since version 1.44121.1. On the Code tab, values above 900 have no further effect.